The product manager of a meal-planning app keeps asking which subscribers hit slow replies from the Claude-powered recipe helper. The developer answers by matching request times against account records by hand, although the team already uses Mixpanel.

Mixpanel is a partner platform for OpenTelemetry tracing from the Claude API and the Anthropic SDK, and it receives Claude traces tied to the application's users. A trace is the full record of one request through a system, and traces can be used to track latency and token spend. That link to users is what the manual matching tries to reproduce.

Traces go to Mixpanel over the OpenTelemetry Protocol (OTLP). The developer can set up SDK tracing by installing the SDK and registering a tracer provider, which needs no permission. API tracing needs the Admin permission and a destination added in the Claude Console or Admin API.